Events and threads of a dynamic workflow run in Claude Managed Agents (beta) show how the work was divided, even though they omit the workflow's text. The dynamic workflow is the plan the agent wrote for the run. `workflow_run.created` gives the names and descriptions of the run and of its phases. Each thread, a separate event stream for one agent, shows the input it began with. Together they reveal the split and what every thread was first told, so it is wrong to tell a user that the events cannot show this.